The developer of a sports statistics app tells her agent to open `/data.csv`, the same path she gave when attaching the file, and nothing exists there. She suspects the upload failed.

The file is present, in a different place. In Claude Managed Agents (beta), `mount_path`, the location requested for a file resource, is rooted under the session's uploads directory, `/mnt/session/uploads/`. It is not measured from the root of the sandbox. Her Python call, using an existing `agent`, `environment` and uploaded `file`:

```python
session = client.beta.sessions.create(
    agent=agent.id,
    environment_id=environment.id,
    resources=[
        {"type": "file", "file_id": file.id, "mount_path": "/data.csv"},
    ],
)
```

This places the file at `/mnt/session/uploads/data.csv`. The code can stay as it is; her instructions to the agent should name that full path instead of `/data.csv`.